Reviewing all the work on a branch since it split from the default branch is one of three comparisons offered by the diff panel in Claude Code (opened with `/diff` in fullscreen rendering, v2.1.287 or later). The cycle runs from the current session's changes to a single list of uncommitted changes, and then to that whole-branch view. Whichever one you pick is remembered per repository. The key that steps through them is `Ctrl+X B`, unless you have rebound it.